**The Ruby and Python calls for listing Anthropic org members look almost identical. Can I translate one into the other line for line?**

The call translates directly, but the paging needs attention. Both SDKs reach the Admin API, Anthropic's organization-management API, through `client.beta.organization.users.list(...)`, with `limit=10` in Python and `limit: 10` in Ruby.

Python's return value is an iterator that fetches later pages without being asked, treating `limit` as the page size:

```python
for user in client.beta.organization.users.list(limit=10):
    print(f"{user.id}: {user.email} ({user.role})")
```

Ruby has a named method for the same job, `.auto_paging_each`:

```ruby
client.beta.organization.users.list(limit: 10).auto_paging_each do |user|
  # ...
end
```

Reading `.data` in Ruby gives a single page, so a loop over `.data` is no equivalent of the Python loop.